# Interview question with model answer: "Cache reads on our Claude API app are zero. What do you know?"

**What the question tests.** A good candidate separates what the `usage` object proves from what needs another tool.

**Model answer.**

"Prompt caching on the Claude API reuses a prefix that ends at a breakpoint, a `cache_control` marker. `cache_read_input_tokens` counts the tokens served from it. If we send repeated requests that ought to share a prefix and the count never leaves zero, I conclude that a silent invalidator is present, meaning something breaks the match without raising an error.

"I do not yet know its location. Reads are possible only at positions where a prior request wrote a breakpoint. When the prefix breaks, the count simply falls, frequently to zero, and the number carries no offset. To localize the break I would log two requests and compare their rendered prompt bytes, or opt in to cache diagnostics if our platform supports it."

**Follow-up.** *It is a conversation loop, and each request writes almost the full history to cache. Do you diff right away?*

"No. I check the model and the turn shape beforehand. If thinking is on and the model is one that strips thinking blocks from earlier turns, the cache is invalidated server-side. A payload diff cannot localize that, and cache diagnostics cannot either, so time spent comparing would be wasted. I also check whether any single turn adds more than 20 positions, counting a parallel tool-call run as one, because that cause is hidden from both tools too."

**Weak answers** treat zero reads as pointing to a specific block, or trust a clean diff as proof of health.